**Can two custom Skills share a human-readable label? And what if I don't supply one?**

In the current Claude Skills API (no beta header), yes. The label field is `display_name`; it holds up to 255 characters and doesn't have to be unique. Leave it out and it's derived from the `name` in the Skill's `SKILL.md` file.

Requests that send the `skills-2025-10-02` beta header follow different rules. There the label is `display_title`, limited to 64 characters and required to be unique per workspace. When migrating, rename `display_title` to `display_name` in your code, and don't depend on the label to tell Skills apart.